# Worked example: following a 720P frame through a Zoom Meeting SDK Linux recording

The Zoom plugin, a partner-built plugin in anthropics/knowledge-work-plugins, has a scenarios guide for Meeting SDK Linux with a recording bot. This example traces the frame size from subscription to the final MP4.

**Requesting the stream.** On an `IZoomSDKRenderer*`, the bot calls `createRenderer(&video_renderer, new VideoRecorderDelegate())`, where `VideoRecorderDelegate` is its own class that writes frames to a file. Next come `video_renderer->setRawDataResolution(ZoomSDKResolution_720P)` and `video_renderer->subscribe(user_id, RAW_DATA_TYPE_VIDEO)`.

**Sizing one frame.** A YUV420 (I420) frame is stored as three contiguous planes, with dimensions read from `GetStreamWidth()` and `GetStreamHeight()`. For a frame of 1280 by 720:

| Plane | Getter | Formula | Bytes |
|---|---|---|---|
| Y | `GetYBuffer()` | `width * height` | 921,600 |
| U | `GetUBuffer()` | `(width/2) * (height/2)` | 230,400 |
| V | `GetVBuffer()` | `(width/2) * (height/2)` | 230,400 |

The three writes total 1,382,400 bytes.

**Merging.** Post-processing uses FFmpeg, and the command states the same frame size:

```
ffmpeg -video_size 1280x720 -pixel_format yuv420p -f rawvideo -i video.yuv -f s16le -ar 32000 -ac 1 -i audio.pcm -c:v libx264 -c:a aac -shortest output.mp4
```

The audio file is read as 16-bit little-endian PCM, mono, at 32 kHz. The output carries libx264 video and AAC audio.

**When the resolution is chosen at run time.** To adapt to the SDK version, the guide also offers a loop that starts with the highest resolution and falls back gracefully, keeping the first one that returns `SDKERR_SUCCESS`:

```cpp
ZoomSDKResolution resolutions[] = {
    ZoomSDKResolution_1080P,
    ZoomSDKResolution_720P,
    ZoomSDKResolution_360P
};

for (auto res : resolutions) {
    SDKError err = video_renderer->setRawDataResolution(res);
    if (err == SDKERR_SUCCESS) {
        std::cout << "Using resolution: " << res << std::endl;
        break;
    }
}
```

This loop can settle on 1080P or 360P, whereas the FFmpeg command as written names 1280x720.